July 1, 2026 is the earliest date on which a tenant-level analytics range in Claude for Government can start. The range must also stay inside the last 365 days, counting today, so both conditions have to be met. Days are counted in UTC. A tenant administrator chooses a period within these limits on the beta **Analytics** page of the tenant admin portal by setting the **First day** and **Last day** fields.